**Q: My script reads Claude Desktop's `history-import-status.json`, but on some laptops I can't find anything for our org. Does that mean the migration to Claude Enterprise failed?**

Not necessarily. In this file, written by Claude Desktop 4.16336.0 and later, an entry appears under `imports` when a Claude account signs in to your organization in that Windows, macOS, or Linux user account. Each entry carries `account` and `organization` IDs in lowercase, so compare against the lowercase form of your organization ID.

If no entry has your ID in `organization`, one of three things applies. The user hasn't signed in to your organization yet, Anthropic has paused the migration, or something kept the migration from running, such as `importThirdPartyHistoryIntoOrgUUID` not arriving as a device policy. For that last case, the app's `main.log` usually gives the reason.